A homeowners' insurance portal drafts claim letters with Claude Opus 5.5. When a request is declined, the developer's code resends it to whichever model the team likes that month, and she wonders whether her choice of second model is restricted.

On Claude Platform, the answer depends on how the retry happens. Each requested model has its own set of permitted fallback models, and two things must use a model from that set. One is an entry in the request's `fallbacks` list. The other is a retry that redeems fallback credit by sending a credit token. For Claude Opus 5.5, the set is `claude-opus-5` and `claude-opus-4-8`.

A retry that carries no credit token is unrestricted and can go to any model. Her current code is therefore valid, and it needs a permitted model only once she adds a `fallbacks` list or starts redeeming credit.